A support lead writes skills for Claude Code, each defined in a `SKILL.md` file that starts with YAML frontmatter, a block of metadata keys above the body. Some teammates write `display-name`, others `display_name` or `displayName`, and one file with a YAML typo once did nothing at all, with no error.

Claude Code 2.1.186 (June 22, 2026) eased both problems. The keys `display-name`, `default-enabled`, `fallback` and `metadata.*` began accepting kebab-case, snake_case and camelCase, so all three spellings her teammates use are valid. The change named only those keys.

The release also altered how malformed frontmatter is handled: the skill body loads with empty metadata instead of failing silently. The typo still needs fixing, because a skill loaded that way has none of the metadata its author wrote.